**The function has finished: how does Claude get the output?**

After an application runs its own `send_email` function at Claude's request, it has to report the outcome, and the mechanism depends on the API in use. In Managed Agents the report is an event: the application answers an allowed call with `user.custom_tool_result`. In the Messages API the report travels in a follow-up request, which carries the outcome as a `tool_result` block.